`session.id` and `document.url` are the attributes used for user attribution when Office agents run on a direct provider deployment (Amazon Bedrock, Google Vertex AI or a gateway). The first is an opaque session identifier, and the second is the URL of the open Office document. Spans exported to a custom OpenTelemetry collector from these deployments carry no user identity, so you join these two values against your own identity provider's session logs to find out which person a trace belongs to.